**No shell at all on a Windows machine**

Elena administers a lab of Windows workstations. She denied the Bash tool in Claude Code and assumed that Claude would simply run commands through PowerShell instead. A student then reported that Claude could not run a single command, and Elena spent an afternoon guessing why.

Denying the Bash tool can also turn off the PowerShell tool, and in that case Claude has no shell tool left. Claude Code 2.1.287, released on October 1, 2026, added a startup warning on Windows for this situation. The warning appears when Claude Code starts, so the cause is visible before anyone asks for a command to be run.

Elena checks the lab machines with `claude --version`. When the warning shows up, she knows that her Bash deny is the thing to reconsider.